**Q: A colleague set up a scheduled agent on our self-hosted Claude Managed Agents server and is on vacation. I have admin. Can I edit it or trigger a run by hand?**

You can't do either. Three actions on a scheduled deployment belong to its creator alone: updating it, unpausing it, and running it manually. Being an administrator doesn't add you to that list.

As an administrator, you can read, pause, or archive anyone's scheduled deployment, including your colleague's. That is enough to inspect it or halt it if it misbehaves. Think before you pause, however, because only the creator can unpause it. A pause from you would hold until your colleague returns and lifts it, and any edit or manual run has to wait for them too.